**My renderer crashed on a missing `citations` key. Bug?**

*I loop over the assistant's `content` from the Claude Messages API (`claude-opus-5-6`, citations enabled on my `search_result` blocks) and read `citations` on every block.*

Your loop's assumption is the problem. When `claude-opus-5-6` cites search results, the reply is divided into several `text` blocks. The ones built on a search result have a `citations` array, while the connective text between them can lack the field entirely. A linking block may be as bare as this:

```json
{
  "type": "text",
  "text": "\n\nTo set this up from scratch, you'll need to "
}
```

Treat `citations` as optional on each block. Display the blocks' text in order to show the complete answer, and add source markers only where the array is present.